**Could someone paste a complete Java example of a GitHub helper built on Claude Managed Agents? Fragments keep confusing me.**

This agent runs on `claude-opus-5-6`. It has one `addMcpServer` declaration and two `addTool` calls: the agent toolset (`BetaManagedAgentsAgentToolset20260401Params`, here with both web tools off) and the MCP toolset.

```java
var agent = client.beta().agents().create(AgentCreateParams.builder()
    .name("GitHub Assistant")
    .model(BetaManagedAgentsModel.of("claude-opus-5-6"))
    .addMcpServer(BetaManagedAgentsUrlMcpServerParams.builder()
        .name("github")
        .url("https://api.githubcopilot.com/mcp/")
        .build())
    .addTool(BetaManagedAgentsAgentToolset20260401Params.builder()
        .defaultConfig(BetaManagedAgentsAgentToolsetDefaultConfigParams.builder()
            .permissionPolicy(BetaManagedAgentsAutoPolicy.builder().build())
            .build())
        .addConfig(BetaManagedAgentsWebFetchToolConfigParams.builder().enabled(false).build())
        .addConfig(BetaManagedAgentsWebSearchToolConfigParams.builder().enabled(false).build())
        .build())
    .addTool(BetaManagedAgentsMcpToolsetParams.builder()
        .mcpServerName("github")
        .build())
    .build());
```

Run this once during setup and store the agent ID, because the create call does not belong in the request path. Credentials for the GitHub server go in a vault attached to the session.